A white-label newsletter builder shows each customer a badge saying whether their recurring agent job is active. The badge comes from the builder's own database, which is updated only when someone clicks in its interface. Changes made by an engineer's script go unnoticed, and the badge turns out wrong.

Those jobs are scheduled deployments in Claude Managed Agents, agents that run on a cron schedule (beta header `managed-agents-2026-04-01`). Each lifecycle change of a deployment is delivered as a webhook event of type `deployment.*`. Six changes are covered: created, updated, paused, unpaused, archived and deleted. A webhook handler that updates the database on these events keeps the badge current with no polling.

The `deployment_run.*` events are a different family. They report the outcome of each scheduled run (started, succeeded, failed), and manual runs don't emit them.